Add from a repository lets you add a Claude plugin marketplace that lives in a Git repository. It is found under Customize > Plugins > "Add" > "Add marketplace." Enter a repository URL, or the `owner/repo` form for GitHub. Repositories on github.com work, as do public repositories on gitlab.com and bitbucket.org. In an organization that limits which marketplaces can be added, Claude refuses any repository the organization doesn't allow; an Owner can tell you which sources are permitted.